The prepress agent at a print shop checks customers' PDFs and runs a shell script that reports page sizes. Its developer tried to narrow it with a prompt paragraph saying "never edit, never browse", yet every built-in tool stays switched on.

Claude Managed Agents can narrow the set in configuration. The prebuilt toolset `agent_toolset_20260401` holds eight tools, and listing it bare enables all of them. Setting `"enabled": false` in `default_config` reverses the starting point, and each wanted tool then gets a `configs` entry with `"enabled": true`:

```json
{
  "tools": [
    {
      "type": "agent_toolset_20260401",
      "default_config": { "enabled": false, "permission_policy": { "type": "auto" } },
      "configs": [
        { "name": "bash", "enabled": true },
        { "name": "read", "enabled": true }
      ]
    }
  ]
}
```

Only `read`, which handles PDFs, and `bash` are available. Both fall under `auto`, the policy in which the server evaluates each call and runs, denies or pauses it.